**Exam is exactly four weeks away. Does the claude-for-legal study plan treat that as cramming?**

No, four weeks out still falls in normal mode. The study-plan skill (`/law-student:study-plan`) in Anthropic's claude-for-legal Law Student plugin begins building the schedule by calculating weeks-to-exam from today's date. With 4 or more weeks remaining, it uses normal mode, which divides the time into learning, drilling and review phases. With less than 4 weeks remaining, it uses cram mode, which puts high-yield topics ahead of full coverage. You can override the threshold in one direction: the `--cram` flag forces cram mode even when the exam is more than 4 weeks away.